The monthly Claude API bill for a meal-planning app has doubled, and the developer's first idea is to swap in a cheaper model. Model selection should be the last lever pulled. It caps the intelligence ceiling of the app, and without an eval (a scored set of the app's own tasks) a model swap is the riskiest change available.

The order runs like this. Free wins come first because they lower cost without lowering quality: prompt caching, input-token and output-token hygiene, loop hygiene and batch processing. Effort and budget tuning follow. Model choice comes after those.

A project that has an eval and runs a hillclimb, meaning one change at a time, kept or reverted on the results, is the exception. It can explore model and effort together early, because the eval can detect when a stronger model at lower effort is the cheaper option.